**Where Claude connects to a remote MCP server**

A remote MCP (Model Context Protocol) server, one that the developer hosts and exposes over the internet, can be reached by Claude from five places: claude.ai, Claude Desktop, Claude mobile, Cowork, and Claude Code. All five apps are backed by the same connector infrastructure. A connector is what Claude's users see when they use the developer's MCP server.